**Q: We're building a Claude agent in Python to clear a support ticket queue. I'm nervous about letting the SDK summarize away its history. Is this kind of work actually suited to that?**

The Claude Cookbook tutorial of November 24, 2025 calls ticket processing a perfect use case for SDK-based context compaction, the `compaction_control` feature that replaces history with a summary at a token threshold. It gives four reasons:

- Each ticket workflow is largely independent.
- You need completion summaries, not full tool results.
- Natural compaction points exist after several tickets are completed.
- The workflow is iterative and sequential.

Ticket IDs, categories, priorities, teams and outcomes are retained. Full knowledge base articles and complete drafted responses are lost, which is usually acceptable. If the agent runs on Opus 4.6, server-side compaction is recommended instead.